**Q: Got my key from Claude Console. How do I test the connection now?**

Send a request with it. The way to check connectivity to the Claude API is to use your API key to make a test request to the API. If you need something to model the request on, Anthropic's Getting started documentation includes an example. Sending the request is the second of three steps: creating the key comes before it, and confirming success comes after. For that last step, you can look at the status code of the response, its body, and any error messages.